Picture Claude entering text in a message box and then pressing Send. Under the beta browser toolset in the Claude Python or TypeScript SDK, those steps arrive as a `type` call and a `left_click` call, the same members (actions) used for routine page interaction. Purchases and accepted terms travel the same way. An approval callable that questions a person only about `javascript_exec` and `file_upload` would wave the message through. Human review of such steps requires the toolset's `confirm` callable to ask about ordinary members like `left_click` and `type` too.